**Get Plugin Usage (Claude Analytics API)**

Get Plugin Usage is an endpoint among the Claude API's organization Analytics endpoints. For a given day, it returns two kinds of usage for each plugin: installs and invocations. The results are paginated. The method and path are:

```http
GET /v1/organizations/analytics/plugins
```

The Analytics reference describes `AnalyticsPluginActivity` as the object for per-plugin install and invocation activity on a given day.